**The service is called Agent Platform, so I searched the Anthropic Java SDK for an Agent Platform client for Claude. What name should I be looking for?**

Search for `Vertex`. In Java, Claude Models on Google Cloud (Google managed), which Google runs as part of Agent Platform, is called through `VertexBackend`. The client is `AnthropicVertex`, with these language-specific forms: `AnthropicVertexClient` in C#, `vertex.WithGoogleAuth()` in Go, `Anthropic\Vertex\Client` in PHP and `Anthropic::VertexClient` in Ruby. Each Anthropic SDK has `Vertex` in the client name, in all lowercase for Go. Don't be drawn to `GoogleCloudBackend` by its name: that Java client belongs to Claude Models on Google Cloud (Anthropic managed).